`RoleDigest` is a 20-character value that forms the end of the CloudFormation stack name for customer-owned storage on Amazon S3 in Enterprise Frontier Safeguards (beta). The full name follows this pattern:

```text
anthropic-storage-<RoleDigest>
```

You don't have to supply the value, because the deploy command from the Claude Console's **Connect storage** dialog already contains it. Leave the name untouched: the template refuses a stack called anything else.